**Timeline: Auto Mode Becomes the Default in Claude Code**

In Claude Code's auto mode, a classifier reviews each tool call instead of the user approving it through a prompt. These dates come from Anthropic's article of August 7, 2026 and its later update.

**Mid-May onward.** Gusto's reported figures begin here. By Anthropic's account, roughly 10% of the company's sessions from then on included a classifier denial, which Anthropic read as evidence of real work done without slowing legitimate tasks. Gusto had turned to auto mode because permission fatigue was driving engineers toward bypassing permission checks altogether.

**August 7, 2026.** Anthropic announced the new default and described three outcomes for Pro, Max, Ultra, and Team users:

- Those with no default permission mode set would get an in-product notice, and their new sessions would start in auto mode automatically.
- Those who had chosen a different default might see a one-time prompt asking whether to switch.
- Those whose Team admin had set a default in managed settings would see nothing change.

On that date, auto mode was still opt-in for Enterprise users and for people accessing Claude Code via the Claude API.

**August 14, 2026.** Anthropic gave this as the day new sessions on Pro, Max, and Team plans would begin running in auto mode.

**"The coming month."** This was Anthropic's planned window, as stated on August 7, for making auto mode the default for Enterprise and API users. It said Enterprise admins would be notified first.

**October 22, 2026.** An update said auto mode would roll out the following week as the default for new sessions in most Claude apps on Pro, Max, and Team plans, and that Enterprise admins would get an email before it became the default for their organizations.